**Twenty minutes in and the delete is still refused**

That is within the normal range once removal is under way. Deleting the External Storage (Anthropic's record of a customer-owned Amazon S3 bucket used with Enterprise Frontier Safeguards, a beta feature) can need about 30 minutes of resending the Admin API call every few minutes. Continued refusal past the one-hour mark is the time to reach your Anthropic account team. A 503 along the way leaves everything as it was, so repeat the call later. This schedule applies when the record shows `status.removal_started` as `true`.